Even with idle release set to 30 minutes, Aiko finds one Claude Code session that has occupied its runner slot since morning. Its turn ended long ago, but a background task is still running.

Some sessions in Claude Code self-hosted environments (public beta on Team and Enterprise plans) don't count as idle, so they keep their slot past the `--release-idle-session-min` limit. Examples include a finished turn that isn't waiting on its user while a background task keeps running, a turn waiting on an approval that a non-MCP tool requests while that tool runs, and a turn waiting on an MCP server's `elicitation/create` request. Aiko should also start her runners with `--kill-session-after-min`, the backstop for runaway sessions and for those that never go idle.